**Q: Can a Claude Code skill run in its own sub-agent instead of my main conversation? What do I put in the file?**

Claude Code 2.1.0 added support for running skills and slash commands in a forked sub-agent context. You turn it on with one line in the skill's frontmatter:

```yaml
context: fork
```

Two related frontmatter additions shipped in the same version. Skills gained an `agent` field, which specifies the agent type used for execution. The `allowed-tools` field began accepting YAML-style lists, a change the changelog describes as making skill declarations cleaner.